Citable documents, meaning documents that Claude can cite, became supported inside client-side tool results on September 3, 2025. Anthropic announced the launch in the Claude Platform release notes for that date. A client-side tool result is the output that a tool running on the client side hands back after a tool call. With this launch, such a result could carry a document for citation.